**Why the wait tool's entry stays in `tools`**

Bringing the async wait tool back partway through a Claude Messages API conversation depends on its entry still being present in `tools`. The block that restores the tool carries `{ "type": "tool_reference", "name": "wait" }`, which names that existing entry and supplies no definition. Don't delete the entry and expect to define the tool later in a `system` message, because defining the wait tool is beyond what a `tool_addition` block can do.